**The weeks before any code gets written**

Kenji has just joined a logistics company and has been asked to propose a redesign of its route-planning service. He doesn't yet know how the service works or how it came to be this way, and his manager expects a written technical proposal. No code is due for weeks.

Claude Code, a coding agent that reads a repository, edits files, and runs commands, covers this early work in two lifecycle stages. In the Discover stage, it helps explore a codebase and its history, search documentation, and onboard and learn. In the Design stage, it helps plan the project, develop tech specs, and define architecture. Kenji can begin by asking Claude Code about the service's code and its history, then move on to drafting the tech spec and working out the new architecture with it.